Two features of a museum audio guide share an opening. The tour narrator sends four system blocks and marks the fourth for reuse. The gift shop helper sends only the first two of those blocks, marks the second, and its developer expects the narrator's earlier calls to have stored them. They did not.

In Claude prompt caching on the Messages API, cache writes occur only at a breakpoint. Marking a block with `cache_control` writes exactly one cache entry: a hash of the prefix ending at that block. Nothing is written for any earlier position, so the narrator's requests left an entry at block 4 and none at blocks 1, 2 or 3. If the narrator also sets `cache_control` on block 2, an entry is written there, and the gift shop helper's identical two-block prefix can read it. A request may carry up to 4 breakpoints.